The **Claude Code Review** check run is how Claude Code's Code Review feature shows that a review exists on a pull request. If the pull request has no such check run, no review started. Begin by commenting `@claude review`. Afterwards, look for a check run titled **Code review queued...** or **Code review in progress...**. A 👀 reaction on your comment is not confirmation that a review is coming.